So that an agent's contributions and access can be audited, each agent needs its own distinct identity. So that a team's knowledge builds up rather than evaporating, what agents can learn needs a durable record. Humans and agents also need a single shared context to work from. These three design aims follow from the view that teams today are partly human and partly agent, and they were stated for Asana, in an Anthropic article dated September 29, 2026, by its Chief Product Officer, Arnab Bose.